**Decision guide: classifying a control deficiency with the sox-testing skill**

When SOX 404 control testing turns up a problem, the sox-testing skill in the finance plugin of Anthropic's knowledge-work-plugins repository has Claude classify it. This happens in step 6, titled Document Control Assessment, which sorts identified deficiencies into three categories: Deficiency, Significant Deficiency and Material Weakness. The questions below follow the skill's definitions.

**Does the control let management or employees prevent or detect misstatements on a timely basis?** If it does not, the finding is a Deficiency. The skill names three things to consider at this point:

- how likely a misstatement is
- how large the potential misstatement could be
- whether compensating controls exist

**Is there a reasonable possibility that a material misstatement will not be prevented or detected on a timely basis?** A yes places the finding in the Material Weakness category. The definition applies to a single deficiency or to a combination of deficiencies.

**If the finding is less severe than a material weakness, is it still important enough to merit attention by those responsible for oversight?** In that case the skill calls it a Significant Deficiency. Here too the subject may be one deficiency or several in combination.

The two more serious categories are therefore defined by different tests. Material Weakness turns on the reasonable possibility of an undetected or unprevented material misstatement, while Significant Deficiency is defined relative to it, as less severe but deserving the attention of those in oversight roles. The skill offers no audit or legal advice, so a qualified financial professional should review any such assessment before it enters audit documentation.